`directory_connector_id` is the path parameter of the Claude API's Get Connector Request Block endpoint, `GET /v1/organizations/connector_request_blocks/{directory_connector_id}`. It is a string holding the ID of the connector's listing in the connector directory, prefixed `mcpd_`. The same ID appears as `directory_connector.id` on Connector Requests and on Connector Request Blocks. The endpoint is in the beta Connectors API, available only to Claude Enterprise organizations and not to Claude Platform (Claude Console) organizations or ones with HIPAA readiness enabled.